Tool definition on Claude Platform has three parts. The first is the schema, which the developer specifies for each tool. The second is an effective description of the tool. The third is control over when Claude calls it. With the SDK tool runner, in beta on every model, tools are defined using SDK helpers and then run by the runner; in Python, the `@beta_tool` decorator defines tools with type hints and docstrings.